**Plugin marketplace (Claude Code)**

A plugin marketplace in Claude Code is a repository or directory that contains a `.claude-plugin/marketplace.json` file. That file lists plugins and says where to fetch each one. A plugin is a directory of skills, agents, hooks, MCP servers, or other components that Claude Code installs and loads as one unit. The marketplace works as a catalog of such plugins. It is not a hosted store.